A fitness coach finds a plain link where his workout clip used to play, and a blank spot where a borrowed photo was. He moved the project from standalone Claude Design to Claude, where outside media behaves differently.

Videos embedded with the Google Drive, Vimeo, or Loom player can play on the page for people signed in to Claude who can open the video. Other embeds, such as YouTube videos or Google Slides, don't play; in most cases a link appears and opens them in a new tab. In organizations with the HIPAA-ready configuration, no videos from other websites play on the page. Uploaded videos aren't affected, and video files up to 32 MB move with the project. Pictures linked from other websites don't show, so he adds the photo to the project.